Web fetch, when paired with web search on Claude Platform, retrieves the complete content of a page that the search turned up. The pairing helps when the answer sits inside long-form material such as documentation pages, articles or specifications, which a search snippet cannot fully capture. With the entire page available, Claude is able to cite specific passages from it.